The Ubersuggest plugin for Claude supports site audits. Its marketplace listing says a user can run a crawl of their own site, meaning an automated pass through its pages, and track the crawl's progress. The user then gets a list of technical issues along with the URLs those issues affect. PageSpeed performance audits are offered as well, under the same site audit heading.